**I made a vault and put a `wag` credential in it. Is that the whole setup?**

You've finished two of five steps. Workload authorization grants (WAG), in beta and by request for Claude Managed Agents, let an agent call an MCP server under its own identity. Setup starts with a vault, created like this in the Python SDK:

```python
vault = client.beta.vaults.create(display_name="Service accounts")
print(vault.id)
```

Adding the `wag` credential is step two. Three steps are left:

3. Copy the `issuer` URL from the `auth` object in the credential response.
4. Register that issuer with the MCP server's authorization server.
5. Reference the vault at session creation, as you would any other vault.